# Post-incident review: first replies stayed slow after adding a pre-warm

**What the team intended.** A support bot built on the Claude Messages API had a slow first reply each morning because its long system prompt was not yet cached. The team added cache pre-warming: a request with `max_tokens: 0` and a `cache_control` breakpoint, sent before any user arrives. Such a request loads a system prompt or tool definitions into the prompt cache, which can reduce the cache-miss penalty on the first interaction and lower time-to-first-token (TTFT).

**What happened.** The warm-up call reported a nonzero `usage.cache_creation_input_tokens`, the field that confirms a write took place. (A sample response for a default `{"type": "ephemeral"}` breakpoint shows 5120 there, all under `cache_creation.ephemeral_5m_input_tokens`, with `ephemeral_1h_input_tokens` 0, `cache_read_input_tokens` 0 and `input_tokens` 8.) An entry existed, yet the first customer's request did not hit it.

**Cause 1: automatic caching.** The warm-up set `cache_control` at the top level of the request. Automatic caching attaches the breakpoint to the last block, and in this request the last block was the throwaway user message. The entry was therefore keyed to that placeholder, which no customer sends.

**Cause 2: mismatched settings.** The warm-up used a different `output_config.effort` from production. Effort and the thinking configuration are both rendered into the prompt, so a difference in either can produce an entry that live traffic never reads.

**Fixes.**
- Use an explicit, block-level breakpoint on the last block that the warm-up shares with real requests, here the system prompt.
- Build both requests from one shared thinking and effort configuration.
- Remember that a `max_tokens: 0` request is rejected with `invalid_request_error` if `thinking.type` is `"enabled"`.